**My downstream step needs typed fields from Claude, and digging through the log JSON feels fragile. Does claude-code-base-action have something better?**

It does. For typed automation output, the Claude Code Base Action README recommends passing `--json-schema` in the `claude_args` input and then reading `steps.<id>.outputs.structured_output`, in preference to parsing the full execution log. Replace `<id>` with the `id` of the step that runs the action. With a step whose `id` is `code-review`, a later step would reference:

```yaml
${{ steps.code-review.outputs.structured_output }}
```

The `structured_output` value is a JSON string containing the structured output fields, and it applies when `--json-schema` is provided in `claude_args`. The full log is a separate output, `execution_file`, which the README's PR review example parses to pull out a markdown review.